**`accept` is not proof of consent**

`accept`, a response type of the `user.mcp_elicitation_response` event in Claude Managed Agents on Amazon Bedrock (beta), does not show that the consent succeeded. The response answers an elicitation, in which an MCP server asks a person to act before a tool call can finish. Only the MCP server knows whether the consent went through, and after an `accept` it can ask again with a new `agent.mcp_elicitation` event.